Crossword setters using a clue-checking tool want two things printed for each clue: how Claude worked it out, and the verdict. The tool's Java code reads only the answer text and discards everything else in the reply.

A Claude API response holds a list of content blocks, and thinking and text are separate kinds of block. In the Java SDK, the code loops over `content()` and asks each `ContentBlock` for both kinds. `thinking()` and `text()` each return an `Optional`, so only the matching branch runs:

```java
for (ContentBlock block : client.messages().create(params).content()) {
    block.thinking().ifPresent(t -> System.out.println("[working] " + t.thinking()));
    block.text().ifPresent(t -> System.out.println(t.text()));
}
```

On Opus 4.7+, Sonnet 5+, and Fable and Mythos 5, 5.1 and 5.2, thinking text is empty by default. For the first line to show anything, `params` needs `.thinking(ThinkingConfigAdaptive.builder().display(ThinkingConfigAdaptive.Display.SUMMARIZED).build())`.